**The cache point part**

A cache point is a part that a developer adds by hand to a request for Claude on Amazon Bedrock to control what prompt caching stores. In Python it is written as:

```python
{"cachePoint": {"type": "default"}}
```

Prompt caching, which saves Claude's processing work for reuse in follow-up requests, is not enabled automatically. It takes effect only when the developer includes a cache point, and the position of that part determines what gets cached.